**@ mentions for MCP resources in Claude Code**

An @ mention in Claude Code references a resource exposed by an MCP (Model Context Protocol) server, in much the same way it references a file. Typing `@` in the prompt opens an autocomplete menu where resources from all connected MCP servers appear next to files, and resource paths in that menu are fuzzy-searchable. One exception applies: with `claude -p`, a resource mention stays plain text.